Which credential of a Claude Enterprise MCP tunnel always has its expiry date on the tunnel's page in claude.ai, whatever certificate option the install uses? The certificate authority (CA) doesn't qualify, since you set its date yourself when you supply your own server certificate, and the server certificate's date is either in your install or set by you. The answer is the connect token, which must be replaced before the date shown.